A company that wants to run the Claude Managed Agents server, database and sandboxes itself has to request access first. That request for self-hosted Claude Managed Agents goes to the company's Anthropic account team. Members of a Claude Console organization that has already been given access can sign in to the Console and switch over to that organization.